`bedrock:` IAM actions exist specifically for Claude Managed Agents on Amazon Bedrock (beta), which has its own set of them. Two roles are involved: the role whose credentials sign your requests and the role that a session runs as. They need different permissions, and AWS's guide to Claude Managed Agents lists what each one requires.